**Getting Claude to catch investment tips in user comments**

A community that prohibits financial advice would want "It is a great time to invest in gold!" flagged. In Anthropic's Claude API examples, which run on `claude-haiku-4-5-20251001`, that comment passed `moderate_message`, a Python function whose prompt contains category names and no definitions. It triggered a violation under `moderate_message_with_definitions`, whose prompt explains what each category covers. The deciding entry describes financial, medical or legal advice and states that financial advice includes guidance on investments, stocks, bonds or any financial planning. That entry is the category `Specialized Advice`.